The learning-output-style plugin does not have Claude ask the user to write every piece of code. Four categories are for Claude to implement directly, with no contribution request: boilerplate or repetitive code, obvious implementations with no meaningful choices, configuration or setup code, and simple CRUD operations. Anthropic's README for the plugin gives this list under "When Claude won't request contributions."